When a member picks "Send to" on an artifact and asks Claude to create a copy of it in a partner application, the request can show up in the Compliance API activity feed (`GET /v1/compliance/activities`). The entry does not depend on the outcome, so it is no evidence that the copy was made. The feed may also miss some of these requests, since the member's Claude app is what reports them. The type to look for is `claude_artifact_partner_send_requested`, whose object is `ClaudeArtifactPartnerSendRequested`.